A choir secretary approved only her email app when Claude asked for access. Midway through the task a Chrome window popped open with a booking page, though she had never allowed Chrome, and she suspects the permission system failed.

This is a known behavior of computer use, the beta feature that lets Claude click and type on the screen in Claude Cowork and Claude Code (Claude Desktop, on Pro, Max, and Ultra plans). Actions taken in one app can affect other apps. When Claude clicks a link in an email app, the link might open in Chrome even without a grant for Chrome. Claude can be prevented from seeing the Chrome window, but the link can't be stopped from opening. She can reduce surprises by writing specific prompts and monitoring the work, and she can stop Claude at any point.